Tomasz, a wedding videographer enrolled in the Delulus Productions filmmaking course, likes to know what a tool contains before he adds it. A classmate has recommended a Claude plugin for their coursework, and he asks two things: what parts come with it, and what address does it connect to?

The Claude marketplace listing for the Delulus Director plugin answers both under "What's included". Two items appear there. The first is a connector that shares the plugin's name, Delulus Director, and it connects to director.delulus.productions. The second is a component named course-routing, which is described as being for Delulus Productions course work with that connector.

Tomasz can check this himself at claude.com/marketplace/plugins/delulus-director, where both items are shown along with the "Add to Claude" link.